**Bolting web search onto an existing spreadsheet assistant**

*My Claude API assistant has crunched Excel uploads for ages with a code execution version older than `code_execution_20260120`. I plan to leave that entry alone and just append `web_search_20260318`. Any catch?*

Yes: that combination fails. The API rejects older code execution versions when they appear alongside web search or web fetch tools dated `_20260209` or later. Since your app needs code execution for its own file processing, keep the tool and raise it to `code_execution_20260120` or later.

```json
{
  "tools": [
    { "type": "web_search_20260318", "name": "web_search" },
    { "type": "code_execution_20260120", "name": "code_execution" }
  ]
}
```

The same rule covers apps that use the sandbox for data analysis or visualization.